**Requests per minute: the double count in fast mode fallback**

The requests-per-minute limit of a fallback model can be charged twice for one attempt. This happens in Claude API server-side fallback, the feature that moves a refused request to another model, when the attempt is refused at fast speed and then runs at standard speed. Both count, so that model's limit records two requests. Include the extra request when estimating how much fast mode fallback traffic a model's limit can absorb.